A materials scientist is drafting next year's lab budget and needs a line for AI tools. He has heard his group might pay almost nothing, and he wants the real figures and the conditions attached.

On Anthropic's Claude Team plan for scientists, Standard seats are free and Premium seats cost $15 per month. Premium includes everything in Standard plus 5x more usage (extra usage limits apply) and higher limits for long-running analyses.

Several conditions come with those numbers. They are promotional prices for verified research groups, and they last 12 months from sign-up. Anthropic offers them to a limited number of groups and does not guarantee them. Final pricing is confirmed after verification at sign up, so his budget figure stays an estimate until his group has been verified.